Exporting a recipe page, Elif gets the top-level bullet points but loses the indented steps under them, and she also wants to add new notes to the page. The notion-api skill in anthropics/claude-tag-plugins explains that the Notion API's `GET /blocks/{id}/children` lists only a block's direct children, with the params `start_cursor` and `page_size` (up to 100). To reach nested content, her script recurses: for every block marked `has_children: true`, it calls the same endpoint with that block's ID. For the notes she uses:

```
PATCH /blocks/{id}/children
{children: [...], after?: "BLOCK_ID"}
```

This appends blocks to the end, with a maximum of 100, and the body also accepts an optional `after` field holding a block ID.